A freelance developer named Tomasz is budgeting a small automation project. He wants a human to look at one decision per day, and he needs to know what that would cost and what exactly is for sale right now.

On Countersignatory, the exchange plugin in the Claude marketplace where software buys human judgments, the product available to buy today is called Check, with the identifier `check.general`. A Check is an answer from one screened human. Its listed price is $1.25 at a 24-hour deadline. Tomasz can base his estimate on that figure for tasks that can wait a day. Other Countersignatory markets, such as Consensus of 3 or 5, are not yet live, so Check is the one he can purchase.